On call one evening, a site reliability engineer finds that the API no longer accepts one of the beta header values set on her team's agent credential store. She wants to fix it, but she worries that editing the setting will make Terraform replace the store.

The store is an `anthropic_beta_vault` resource from the Anthropic Terraform provider (public beta), and the setting is its `betas` list, the extra values sent in the `anthropic-beta` header. Changing only this list updates the resource in place, so the vault is not replaced. That statement holds for an edit in which `betas` is the sole change.

When the API stops accepting a value, the fix has two parts. She corrects the `betas` list in the configuration, then applies with the refresh flag set to false:

```shell
terraform apply -refresh=false
```